`bloodwork-own-results` is one of the two skills included in the Bloodwork plugin for Claude. It reads a person's own blood test results in Bloodwork, covering their reports, a single marker over time, and what the lab flagged high or low. The skill is meant for use when the person asks about their own blood tests.